Next month a public library's app moves to a new Claude model, and its developer wants proof that nothing got worse. The app recommends books, answers questions about opening hours, and drafts event blurbs. His plan is one large test that covers all of it and yields a single score.

A better start is a narrower question: which use-case or feature needs a number first? An eval for a Claude-powered app consists of input examples, a way to run the app on each, and a way to grade each output, and it should cover one flow. Different features need different inputs and different grading, so a grand unified benchmark is the thing to avoid. If recommendations matter most to patrons, he picks that flow, finds the code that produces them, and builds the eval around it alone.